# A pairing session: pinning a workspace with an organization-scoped key

Two engineers were configuring the Anthropic Terraform provider for the Claude API with a service account key scoped to the organization.

**Priya:** I exported `ANTHROPIC_WORKSPACE_ID`. Does that fill in the provider's workspace?

**Tom:** It doesn't. That variable and `ANTHROPIC_ORGANIZATION_ID` are federation environment variables, and they belong to the credential, like the same-named settings in a profile file. The provider reads `organization_id` and `workspace_id` from its block alone.

**Priya:** So our block names no workspace right now.

**Tom:** Correct, which means the provider treats this key as organization-level. `workspace_id` is optional, and the ID is under Workspaces in the Claude Console. Add it like this:

```hcl
provider "anthropic" {
  organization_id = "00000000-0000-0000-0000-000000000000"
  workspace_id    = "wrkspc_00000000000000000000000"
}
```

**Priya:** I thought that argument was only a check.

**Tom:** Usually it is. The credential sets the workspace, and a mismatch stops the provider with an error. A personal or service account key scoped to the organization is the exception: it acts in whichever workspace the argument names, and errors out if it can't use that workspace. With the argument set, it can also manage the organization resources that accept such a key.

**Priya:** Could I swap in an Admin API key and keep this block?

**Tom:** Not with `workspace_id` in it. Admin API keys are organization-level, as are federation and login tokens with only the `org:admin` scope, and their blocks can't set it. The federation token is still tied to a workspace, though, unlike the login. That workspace has to be the organization's default one for the token to manage organization webhooks.